**The project description in Claude**

The description is a brief note entered when a project, a self-contained workspace in Claude, is first set up. It says what the user is working on, and its readers are people: it helps the creator and teammates understand the project's purpose. Claude does not see this description directly. Directions meant to shape Claude's responses belong in the project instructions, which tell Claude how to behave across all conversations in the project.